A conversation that could shut a supplier out of a market, or change how firms deal with that supplier, must not take place or appear to take place in a Model Context Protocol project meeting, call or forum. The same goes for a conversation that could sway how firms treat a customer. Potential suppliers and customers count alongside actual ones under this rule of the MCP Antitrust Policy.